A sprint ticket for a fleet-maintenance logbook app reads: "When the approver's seat is deleted, make the trucking company reauthorize payment." The author assumed that the payment arrangement depends on whichever employee clicked approve.

With Linked billing, that ticket is unnecessary. Linked billing is the beta feature of Claude Platform OAuth on the Claude API that lets customers pay for a product's Claude usage through their own Claude organization. Linking creates a connection between the customer's Claude organization and their user profile, the record in the developer's organization that stands for that customer.

The trucking company's organization owns the connection, not the individual who approved it. If that employee leaves, the connection remains. It usually ends only when the customer unlinks the app, an Admin of the developer's organization unlinks the customer in the Claude Console, or the back end ends it through the API.